**Allowing or denying every tool from one MCP server**

When all the tools that an MCP server provides should be allowed, or all should be denied, Claude Code accepts a wildcard in its MCP tool permissions. The pattern ends in an asterisk and applies to the server's whole set of tools. Anthropic introduced it in Claude Code 2.0.70, and the changelog writes the syntax as `mcp__server__*`.